A recruiter's job posting writer runs on Claude, and its developer grades each draft under keys such as `clarity` and `salary_included`. He has never listed those criteria anywhere else, and he expects to write a converter that reshapes his files into the report format before anything will load.

For a hillclimb eval report, that converter isn't required. The hillclimb v2 schema describes what the adapter produces, namely `state.json`. It is not a strict format for the files that the adapter reads from disk. When `_state.json` omits `metrics`, the built-in `adapter.load()` infers them from the union of the `grade` keys, so both of his keys become metrics.

Declaring them remains an option. The built-in adapter passes `metrics` through from `.claude/hillclimb/<flow>/_state.json` when present, which is how he would set a `label`, `kind` or `scale` himself. In the resulting `state.json`, `metrics` is required.